**Exercise: mapping a spreadsheet of eval runs onto hillclimb's schema**

Your eval log has one line per attempt, with these columns: case id, prompt, topic, difficulty, author, variant, score, judge comment, latency and responding model. Assign each column to a field of hillclimb `state.json` (state schema v2), the file from which `report.html` is rendered.

**Solution.** Case-level columns go on the `Example`. It requires `id`, `prompt` and `results`, and optionally takes `split` (`"train"`, `"val"` or `"test"`), `tags`, `meta` and `attachments`. Attempt-level columns go on a `RepResult`, the record of one repetition.

```json
{
  "id": "refund-04",
  "prompt": "Draft a reply to this refund request.",
  "split": "val",
  "tags": ["refunds", "hard"],
  "meta": { "author": "dana" },
  "results": {
    "v1": [{
      "scores": { "tone": 8 },
      "explanation": { "tone": "Polite, but the apology repeats." },
      "perf": { "latency_s": 4.2 },
      "model": "<model id from the response>"
    }]
  }
}
```

**Notes on the choices.**

- Topic comes first in `tags` because the UI clusters rows by `tags[0]`, which took over from v1's `category`. Difficulty follows and acts as a secondary filter.
- Author has no dedicated field, so it goes in `meta`, the optional `{ [k]: any }` object for arbitrary sidecar data.
- The judge comment is a string stored in `explanation` under the metric id it justifies.
- Latency is a number stored in `perf` under its perf field id.
- `model` holds the id of the model that produced this rep, and its value is taken from the response.
- A conversation log, if you had one, would go in `transcript` as a `Turn[]`.